# Code review: a progress panel built on the Claude Agent SDK for TypeScript

The pull request adds a panel that shows an agent's tasks and notifies the user about results. It targets a version later than 0.3.142.

```ts
if (toolName === 'TodoWrite') {
  panel.tasks = latestSnapshot;
}
```

**Wrong tool, wrong data model.** Headless and SDK sessions stopped using `TodoWrite` in 0.3.142, a breaking change that followed its deprecation in 0.2.136. They now use `TaskCreate`, `TaskUpdate`, `TaskGet` and `TaskList`. Overwriting the list with each snapshot is also the old pattern. Keep a collection keyed by task ID and accumulate into it.

**Use the exported types.** No hand-written interfaces are needed. Since 0.2.141, `@anthropic-ai/claude-agent-sdk/sdk-tools` has exported `TaskCreateInput`, `TaskCreateOutput`, `TaskUpdateInput`, `TaskUpdateOutput`, `TaskGetInput`, `TaskGetOutput`, `TaskListInput` and `TaskListOutput`. All eight are also members of the `ToolInputSchemas`/`ToolOutputSchemas` unions.

**Do not treat every result as an answer to the user.** The description says the panel notifies on each result message. Some results follow a `task-notification` and not a user prompt. Version 0.2.126 added `origin` to `SDKResultSuccess` and `SDKResultError`, forwarding the `SDKMessageOrigin` of the message that triggered the result. Check that field before notifying.

**Optional: show subagent progress.** A subagent is an agent that another agent starts. If the panel should display its text while it works, use the `forwardSubagentText` option from 0.2.119, which streams subagent text deltas to SDK consumers.